**My team has prototyped a claims agent. I've heard Anthropic's financial services webinar with Boris Cherny covers production deployment as well as building agents. Is that correct?**

That is correct. The claude.com page for the on-demand webinar "Claude Code for Financial Services" lists both topics under "What you'll learn." One item is how to build agents for FSI (financial services) workflows using Claude Code and the Agent SDK. Another is best practices for deploying SWE (software engineering), compliance, and claims agents in production. Claims agents are one of the three kinds named there, so a team moving a claims prototype toward production falls within the material that the session says it teaches.